A fellowship applicant fears that if her central assumption turns out false, the whole proposal will count as a failure. She has described only one route from question to result.

Phase 3 of the Adversity Response Planning skill in Anthropic's Bio-Research plugin, The Ensemble View, says that a researcher picks not one project path but an ensemble of possible projects sharing core elements. Its template is:

```
Core Theme: [What stays constant]

Path 1: [Original plan]
Path 2: [If assumption A fails]
Path 3: [If technical barrier B encountered]
Path 4: [If scooped on C]

All paths lead to impactful results, just different ones
```

She fills in the constant theme and one path for each setback. The skill calls this reframing liberating: when adversity strikes, the researcher is not failing but discovering which path in the ensemble she is actually on.